The platform engineer at a game studio has finished deciding which external tool connections his colleagues may use with Claude Code. His manager asks whether the policy work is now complete.

It is not necessarily complete, because MCP server restrictions are only one of several administrative controls that an organization can enforce in Claude Code. MCP servers connect Claude Code to tools, and the restrictions on them, such as `allowedMcpServers`, `deniedMcpServers` and `managed-mcp.json`, govern which servers run. Permission rules and sandboxing are separate admin controls that sit alongside them, and there are others as well.

His next step is the Claude Code documentation page titled "Decide what to enforce", which presents MCP restrictions together with permission rules, sandboxing and the remaining controls. For the threat model that the MCP restrictions defend against, and for how to evaluate a server before approving it, he reads the Claude Code "Security" page.